**User profile: set it when you connect, or not at all**

The user profile of your customer has to be set in the same step that connects their bucket for Enterprise Frontier Safeguards (EFS) on Claude Platform. There is no way to add it later. Leaving it out has a serious consequence: data from other customers can end up in the bucket. In the Claude Console you select the profile in the **Connect storage** dialog box, and with the Admin API you send it as `user_profile_id`.